An office manager runs a Slack channel where staff post facilities requests. The broken printer gets reported four times, half the questions have been answered before, and she spends her mornings forwarding the remainder to the right people.

Request triage with Claude Tag fits this channel. Claude Tag puts Claude in Slack for organizations on Team and Enterprise plans. In an intake channel, meaning one where requests come in, Claude answers what it can, flags duplicates, and routes the rest.

Unlike uses that depend on GitHub, a monitoring tool or a data warehouse, triage works on Slack content alone. She doesn't have to wait for anyone to connect an external service. Claude needs to be in the channel, and if Claude Tag hasn't been set up yet, an Owner in the Claude organization does that.